A strategic plan for a single account, covering stakeholder mapping, engagement analysis, opportunities, risks and action items, is what Claude writes when a user runs `/generate-account-plan <company>`. A full weekly prep briefing comes from `/weekly-brief [date range]`, which looks at the next 7 days unless another range is given. These are the two commands of the Common Room plugin, provided for complex workflows that are better invoked explicitly.